A voice kiosk in a hotel lobby answers guests' forecast questions using Python. Its Claude Sonnet 5 code pinned the model to one function with `tool_choice={"type": "tool", "name": "get_weather"}`. Claude Sonnet 5.6 returns a 400 error for that, so the call is rewritten with the Python SDK:

```python
client.messages.create(
    model="claude-sonnet-5-6",
    max_tokens=1024,
    tools=[{**tool, "strict": True} for tool in tools],
    tool_choice={"type": "auto"},
    messages=[
        {
            "role": "user",
            "content": "What's the weather in Paris? Use the get_weather tool.",
        }
    ],
)
```

The list comprehension enables strict tool use, `auto` leaves the decision to the model, and the user message names the tool to call. This minimal version isn't ready for the kiosk yet. A production request should set an effort level and leave enough of `max_tokens` for thinking; otherwise Claude Sonnet 5.6 can stop before it reaches the tool call.